Suppose you are about to read up on upgrading a research preview MCP tunnel in claude.ai, or to check when a Claude Enterprise tunnel's server certificate expires, and you learn that a tunnel credential has been exposed. Set the planned work aside. The right order is to respond to the leak first and return to the other work afterward, whether or not the tunnel dates from the research preview.